A wedding venue's operations director will give the tuning results five minutes. The developer who improved the venue's Claude-powered inquiry responder needs one file that shows the final standings and then explains what to do about them.

That file is `narrative.md`, which an eval hill-climb (repeatedly changing a Claude app and re-scoring it on a fixed eval) rewrites one last time when the loop ends. The final version has two layers. The final status table stays on top. Below it sits an executive summary in four parts:

1. **Recommended change**
2. **Versus baseline**
3. **Why trust this**
4. **What else was tried**

The director sees the table first and reads the four parts after it. If she asks about one particular inquiry, the developer sends her to `report.html`, which is regenerated afterward and holds the per-case detail.